A support lead at a real-estate agency keeps hearing that virtual tours over Zoom "didn't work" in the company's Android app. Her developers cannot say what state a meeting was in or what failed, and she asks them what the app should be watching.

The Meeting SDK Android Guide, part of the partner-built Zoom plugin for Claude in the GitHub repository anthropics/knowledge-work-plugins, addresses this in the last of its five practical steps: "Add observability for meeting status and SDK callback failures." Observability means being able to see what running software is doing. The guide names two things to observe. One is the status of the meeting. The other is failures in callbacks from the Zoom Meeting SDK (software development kit), the calls that the kit makes back into the app's code. In the guide's order, this step follows any required move to custom UI.